**The role says yes, but the feature is missing**

A marketing manager named Hana tells her admin that her team was promised web search in Claude, yet nobody can use it. The admin opens the team's custom role, sees web search switched on, and is puzzled.

On Claude Enterprise plans, settings managed by role-based access control (RBAC) have two switches. One belongs to the organization and one belongs to the role, and a member gets the capability only when both are on. A role grant alone does nothing while the organization-level setting is off.

The admin should open Organization settings > Capabilities and check whether web search is enabled for the organization. If it is off, someone with the Owner role has to enable it, because enabling features at the organization level requires that role.